An integration consultant is scoping four jobs in one week. A C# app must use a native C++ library, another must use a plain C library, a third must use a COM library, and a C++ app must call into a .NET library. He would like one approach for all of them.

According to the Zoom plugin's UI Integration Guide for Zoom Video SDK Windows (in Anthropic's knowledge-work-plugins repository), the interop technique, meaning the way native and .NET code call each other, depends on the library. A native C++ library used from a C# app calls for a C++/CLI wrapper, the approach the guide teaches. A C library used from C# calls for P/Invoke, which is simpler and needs no wrapper. A COM library calls for COM Interop. In the opposite direction, a .NET library used from a C++ app calls for Reverse P/Invoke or COM.